A maintainer of anthropics/claude-code-action, the GitHub repository for the Claude Code action that answers questions and implements code changes on pull requests and issues, has just finished a fix. She wants it checked and sent for review, and she would rather not spell out every step by hand.

The repository has a command file for this, `.claude/commands/commit-and-pr.md`. Its whole text is a short instruction to Claude:

```
Let's commit the changes. Run tests, typechecks, and format checks. Then commit, push, and create a pull request.
```

The order is part of the instruction. Claude is told to run three kinds of checks first: tests, typechecks and format checks. The word "Then" places the remaining three steps after them: committing the changes, pushing them and creating a pull request. One file therefore covers her whole path from finished edits to an open pull request.